**I'm new to this. I set `-api-version auto` on `cma-dispatcher` hoping it would figure everything out. Why do I still have to give it `-claim-mode`?**

`auto` chooses the Kubernetes Agent Sandbox API version, but you choose the path. `cma-dispatcher` can give a CMA session its Sandbox in two ways: the claim path (`sandbox_claim`), where it creates a SandboxClaim and verifies the pod's service-account token with a TokenReview, and the direct path (`direct`), where it creates the Sandbox itself and the pod proves its identity with a nonce.

`-api-version auto` needs `-claim-mode` so that an upgrade of the cluster cannot change which of those paths the dispatcher uses. Pass both, for example `-api-version auto` together with `-claim-mode direct`.